A tools developer is building an internal bot on the Claude Agent SDK, plus a few scripts that call Claude Code with `-p`, its non-interactive mode. For one department every run fails with a short code, `oauth_org_not_allowed`, and he wants to show those users something more helpful than "unknown error".

That code is how the Agent SDK and `-p` mode surface the Claude Code error "Your organization has disabled Claude subscription access for Claude Code". The API isn't accepting subscription logins for that Claude organization.

His handler can watch for `oauth_org_not_allowed` and tell users the two ways out: ask an admin to enable Claude Code access for the organization, or authenticate with a Console API key instead of the subscription. Changing local settings, environment variables, or CLI flags won't turn subscription access back on.